A meal-kit service's assistant sometimes forgets the last thing it learned, such as a subscriber's dislike of cilantro. The agent writes these preferences to a memory store so that they outlast the chat, and the backend deletes each session the moment the chat window closes.

The immediate deletion is the cause. In self-hosted Claude Managed Agents, deleting a session loses any changes to memory stores that its sandbox has not yet saved. A preference noted just before the chat ended may still be unsaved.

Change the cleanup into two steps: archive the session first, which gives the sandbox time to save those changes, and delete it afterward. On Docker Compose, an archived session's `/workspace` volume is normally removed within about 1 hour, so get any files you want out before archiving.